When a team wants everyone to have identical MCP (Model Context Protocol) servers in Claude Code, the advice is to check `.mcp.json` into git. That shared file differs from the two other options: a project-level `.mcp.json` is available only within its directory, while `~/.claude.json` is a global config available across all projects. These three connection methods, along with the preference for the checked-in file, come from `references/mcp-servers.md` in the claude-automation-recommender skill of the Claude Code Setup plugin in anthropics/claude-plugins-official.